In some workspaces, the organization's own staff do the reviewing that Anthropic's reviewers would otherwise do. The item they receive for that work is a Safety Case. Anthropic Human Review, in which a specialized Anthropic team examines automated safety monitoring findings, is off in every workspace of this kind, without exception. These are the workspaces configured with Enterprise Frontier Safeguards (EFS).